**Stand-alone check in the math-proof siege skill**

The stand-alone check runs in `/math-proof:siege` after the finalize judge writes the final proof.md in the run directory DIR. It searches for references to run files, which a referee reading proof.md alone cannot open:

```
grep -noE 'r[0-9]+_q[0-9]+|round[0-9]+_q[0-9]+|extra_q[0-9]+|r3_verify|[A-Za-z0-9_]+\.answer\.md|[A-Za-z0-9_]*summary\.md|synthesis\.md|ledger\.md|notes\.md|index\.md' DIR/proof.md || true
```

No output means the file is clean. If grep prints anything, the finalize judge is launched once more and told to write out in full, inside proof.md, every argument it relies on. The session notes "standalone-check: resent" in state.md and accepts whatever proof.md that launch leaves, without repeating the check.